"Where do I find the settings for which model the assistant uses and how much it may spend?" a new platform engineer asks on his first day with a clone of Anthropic's anthropics/commerce-agents repository, which contains a shopping agent and a merchant agent built on Claude.

The answer is `config.py` in the shared `commerce_common` package, which both agent roles build on. That module holds `BaseAgentConfig`, and its scope is broad: identity, models, budgets, capabilities, memory, caps and long sessions. His two questions, models and budgets, both fall under it.

He should also know about a second name in the same file before he changes models. `config.py` holds `append_only_history`, which picks the turn loop from the model. The loop that runs an agent's turn therefore depends on the model, and `append_only_history` is where that choice is made.